**Q: Did any well-known companies say how they'd use Claude's Agent Skills when Anthropic announced the feature?**

Customer statements in Anthropic's announcement of Agent Skills, folders of instructions, scripts, and resources that Claude loads when needed, covered Box, Canva, and Notion.

One said Skills teach Claude how to work with Box content, letting users turn stored files into PowerPoint presentations, Excel spreadsheets, and Word documents that follow their organization's standards. Another said Canva plans to use Skills to customize agents and bring Canva deeper into agentic workflows. A third said that with Skills, Claude works seamlessly with Notion, with "less prompt wrangling on complex tasks, more predictable results." The Canva statement described a plan rather than something already built.